**I've handled Text Completions streaming before. Can I treat Claude's Messages API streaming as the same thing, just one run of text?**

That assumption undersells it. According to a reference answer in the evaluation set of the Claude Cookbook guide "Retrieval augmented generation" (July 2, 2024), a Messages API streaming response can contain multiple content blocks, and those blocks can be of varying types. This structure makes Messages streaming more complex than Text Completions streaming.

The same evaluation set shows the variety at the event level: a `content_block_delta` event can carry either a `text_delta` or an `input_json_delta`. Code written for a Messages stream should therefore be prepared for more than one block and more than one block type.